**Q: I've been handed the Claude apps gateway to set up. How do I start it, and do I have to configure every option first?**

You don't. The Claude apps gateway is configured by one YAML file, conventionally `gateway.yaml`, which it reads once at startup:

```bash
claude gateway --config gateway.yaml
```

Anthropic's complete example `gateway.yaml` is a starting template: copy it, delete what you don't need, and fill in your own values. It sets the core sections, including the five required ones (`listen`, `oidc`, `session`, `store` and `upstreams`). It leaves the four HTTP tuning blocks, `access_control`, `limits`, `timeouts` and `rate_limits`, at their defaults, which suit most deployments. One default deserves attention: with both `access_control` lists empty, the gateway serves any client address, so only your network restricts who can reach it.